**Claude PHP SDK, Managed Agents: detaching a resource from a session. Which ID goes where?**

Put the resource ID first, as the positional argument, and pass the session ID as the named argument `sessionID`:

```php
$client->beta->sessions->resources->delete($resource->id, sessionID: $session->id);
```

The order is easy to mix up, because the neighbouring beta methods `$client->beta->sessions->resources->add(...)` and `$client->beta->sessions->resources->list(...)` both take `$session->id` as their first positional argument. With `delete`, that first slot belongs to the thing being removed. Here `$resource` is the object returned when a file was attached with `add`, and its `id` looks like `sesrsc_01ABC...`. The argument name is spelled `sessionID`, ending in a capitalized `ID`.